**Help desk thread: "Our Monday digest never came, and my test run sent no webhook"**

**Developer:** We produce a weekly digest with a scheduled deployment on Claude Managed Agents. Monday's digest is missing. I started a manual run, and my endpoint got no run events.

**Support engineer:** That silence is expected, because `deployment_run.*` webhooks cover scheduled runs only. Other quiet actions include an agent update that publishes no new version, an environment update that changes no field, and archiving an environment or memory store a second time. What arrived on Monday?

**Developer:** `deployment_run.started`, `deployment_run.failed` and `deployment.paused`. Nobody paused it.

**Support engineer:** The failed event means the scheduled run did not create a session. Fetch the deployment run by `data.deployment_run_id` and read `error.type` and `error.message`. An automatic pause follows only a non-recoverable error: an archived subagent, or an environment that is archived or missing. A recoverable failure such as a rate limit leaves the deployment unpaused.

**Developer:** A colleague archived the environment. How will I know that a later run works?

**Support engineer:** `deployment.unpaused` tells you the schedule has resumed. Then look for `deployment_run.succeeded` with the same `data.deployment_run_id` as that run's `.started` event. It confirms that a session was created, not that the digest is finished. Fetch the run for its `session_id` and subscribe to the session events to follow the work.

**Developer:** Which other deployment events exist?

**Support engineer:** `deployment.created`, `deployment.updated` (an edited schedule, for example), `deployment.archived` and `deployment.deleted`. Archiving or deleting the agent can also archive the deployment, so `deployment.archived` may appear without anyone touching the deployment itself.